`client.Files` is the entry point to the Claude Files API in the Anthropic Go SDK. The Files API has left beta, so calls made through `client.Files` carry no beta header at all. There is one version condition: the Go SDK must be at 1.65.0 or later. A project pinned to an earlier release has to upgrade the SDK before it can work with files this way.